On Monday morning, an accounts payable clerk opens a letter from legal asking him to keep invoices and emails tied to a vendor dispute. He wants to know whether he has to reply, and when he can stop.

The default hold notice template in the legal-hold skill of Anthropic's claude-for-legal litigation-legal plugin answers both questions. It asks each custodian, meaning each person holding potentially relevant material, to acknowledge receipt "within three business days" by the reply, link or form that the notice names.

The template gives no end date. It states: "This notice remains in effect until you receive written notice of its release. You may be asked to reaffirm compliance at periodic intervals." He acknowledges now, may be asked to confirm again later, and keeps preserving until a written release arrives.